# How to build and revise a skill in Claude Cowork

A skill is a folder of files and resources that teaches Claude how to do a particular kind of work your way. The quickest route to a new one is to build it together with Claude.

**1. Pick a process you repeat.** A report you run, a format you always use or a checklist you follow all qualify. If you are tired of re-explaining a recurring process, it is a candidate.

**2. Open a new conversation.** Select Cowork if you see the option, then say something like:

> I want to build a skill for [the recurring process you're tired of re-explaining]. Walk me through what you need to know.

**3. Answer Claude's questions.** Expect to be asked what the skill should do, when it should trigger, what good output looks like, and which resources should inform it. Be as specific as you can. Point at real examples of the work, real templates and real prior outputs.

**4. Install the result.** The conversation produces a skill folder that is ready to install. It contains the SKILL.md instructions file along with whatever the skill needs of the other three file types: assets (raw materials such as templates), references (examples of good work) and scripts (small pieces of code). After installation, you can find it in your skills.

**5. Correct it when needed.** Give Claude the correction and ask it to update the skill, for example:

> Add a step that flags any deal over $100K that slipped two stages — that always matters.

**6. Save.** Claude makes the update, and you save the skill to keep the change.